**Change request: move a Docker Compose MCP tunnel behind a TLS-intercepting proxy**

*System.* A running Claude Enterprise MCP tunnel stack on Docker Compose, installed with a setup token. The network's HTTP forward proxy, `proxy.example.corp:3128`, intercepts TLS.

*Inspection choice.* Exempt the tunnel client. The team wants the connect token hidden from the forward proxy. Under this choice the proxy sees only the requests of the setup component, together with its setup token, whose holder can add or revoke a certificate authority (CA) on the tunnel.

*Accepted trade-offs.* The network team must exempt two hostnames. The exempt connections have no Tenant Restrictions header, so Tenant Restrictions won't apply to them.

*Materials.* The stack is already running, so the existing `docker-compose.yaml` and `.env` files are required. An image whose connections are inspected must trust the forward proxy's CA; for this choice with a setup token, that image is `tunnel-gateway`, which runs the setup component and `mcp-proxy`, the stack's own proxy. The build calls for:

- Docker and a container registry
- cosign 3 or later
- the chosen certificate option
- the network team's copy of the forward proxy's root CA certificate

*File edit.* Both services in `docker-compose.yaml` receive the proxy address. The `tunnel-client` service already has an `environment` key, so the line joins it. The `setup` service gains a new `environment` key. The fragments below show only the added setting:

```yaml
tunnel-client:
  environment:
    HTTPS_PROXY: http://proxy.example.corp:3128
setup:
  environment:
    HTTPS_PROXY: http://proxy.example.corp:3128
```

*Note for other stacks.* Where the `setup` service was deleted in favor of the team's own server certificate, skip that service.